**Suspending session deletion in Claude Desktop**

An administrator who wants to suspend the deletion of sessions in Claude Desktop has one boolean setting for it, with two spellings that depend on how the configuration is delivered. In JSON, which non-MDM users and Bootstrap configurations use, the path is `sessionRetention.legalHold`. In device management, where keys are deployed by plist or registry, the name is `sessionRetentionHold`. Version v1.52386.0 (2026-09-10) was the release that introduced it.